**`start_path` in `meeting_assistant_started`**

`start_path` is a required field on the `meeting_assistant_started` activity, which the Claude API's Compliance endpoint `GET /v1/compliance/activities` returns when the Claude Meetings assistant is started for a meeting. It says how the assistant was asked to join. The value `session` means it was sent from the member's own app, and `scheduled` means it joined from the member's calendar. A third value, `unspecified`, is also allowed.